A session with async tools, in Claude Managed Agents (beta), has the agent calling its tools from scripts. The shell is affected by this arrangement: several scripts can use it. In the built-in toolset `agent_toolset_20260401`, shell commands are run by the `bash` tool, which executes bash commands in a shell session.